`github_repository` is a resource type accepted in the `resources` list of `client.beta.sessions.create` (Claude Managed Agents, Python SDK). Besides `type`, the entry below has four fields: `url` identifies the repository, `mount_path` says where it appears in the session, `authorization_token` supplies the GitHub token, and `checkout` selects a branch by name. The token comes from the `GITHUB_TOKEN` environment variable instead of being written into the code.

```python
import os

resources = [
    {
        "type": "github_repository",
        "url": "https://github.com/owner/repo",
        "mount_path": "/workspace/repo",
        "authorization_token": os.environ["GITHUB_TOKEN"],
        "checkout": {"type": "branch", "name": "main"},
    }
]
```